**Where early partial output should go**

A test run has printed "40 passed" within its first seconds, and it is tempting to hand that to Claude immediately. With async tools on the Claude Messages API, such text looks like a final outcome, and a model such as `claude-opus-5-6` may take the call as done. Save that output for late results. Also hold back anything written by parties you don't control, such as fetched page text. What remains is a short note that work continues, and that note is the call's first running result (`status: "running"`).